Marisol runs marketing for a small furniture company. Every Monday she pastes the same long instructions into Cowork, then sets up access to her team's outside tools one piece at a time. She wants the whole setup to arrive as one bundle.

A plugin does this. In Cowork, a plugin is a package that extends what Claude can do, and installing one can add skills, MCP connectors, subagents, commands, or hooks in a single step. Skills are reusable instructions that teach Claude a workflow, and connectors are MCP servers that give Claude access to an external service. Marisol can get a plugin from three places: the plugin marketplace, her organization, or a file she uploads. She opens **Customize** in the sidebar and selects **Plugins** to start. Installing doesn't add or sign her in to any connector, so she does that afterward on the plugin's **Connectors** tab.